**Q: Sessions on our Claude Code self-hosted runners hang behind the corporate proxy until the runner stops them. I was going to raise the runner's timeouts to give them more time. What value is enough?**

None, if the proxy is blocking the session's event stream, the open streaming response that delivers messages to the session. Raising the runner's timeouts doesn't help in that case. You only wait longer before the runner stops the session.

The fix belongs in the proxy. Make it pass this response through unbuffered and let it stay open for up to an hour:

```text
GET https://api.anthropic.com/v1/code/sessions/<session-id>/worker/events/stream
```

After changing the proxy, start a new session and check that Claude answers its first message. Self-hosted environments, where these runners execute cloud sessions in your network, are in public beta on Team and Enterprise plans.